The new Claude experience combines chat and Claude Cowork. It is available on Pro, Max, and Ultra plans. On Team and Enterprise plans, it is available where Chat and Cowork unified is turned on. The message box shows whether a user has it: in the new experience, the "Chat" and "Cowork" options no longer appear there, and some steps for working with Cowork projects may look different.